**Code review: an MCP client renames an input response key**

The change under review adds client support for Multi Round-Trip Requests, the Model Context Protocol (MCP) design from SEP-2322 (created 2026-02-03). That proposal is Final and preserved as a historical record, so check the current specification for authoritative requirements before merging.

The server sent an `inputRequests` entry keyed `"github_login"`. Its method was `elicitation/create`, and its params were `"mode": "form"`, a `message` asking for the GitHub username, and a `requestedSchema` requiring a string `name`. The client produced this reply:

```json5
// Incorrect: the key does not match the server's key
"inputResponses": {
  "username": { "action": "accept", "content": { "name": "octocat" } }
}
```

**Comment 1: the key belongs to the server.** The server assigns keys when it issues requests, and the client returns each response under the corresponding key. The `ElicitResult` value is fine, and only the key needs to change:

```json5
"inputResponses": {
  "github_login": { "action": "accept", "content": { "name": "octocat" } }
}
```

**Comment 2: model these as maps.** `InputRequests` is a string-keyed map of one or more server-initiated requests, and `InputResponses` is a string-keyed map of the client's answers. Code that expects a single entry will miss any others.

**Comment 3: cover the whole union.** The proposal's TypeScript schema allows three request types and three result types:

```typescript
export type InputRequest =
  CreateMessageRequest | ElicitRequest | ListRootsRequest;

export interface InputRequests {
  [key: string]: InputRequest;
}

export type InputResponse =
  CreateMessageResult | ElicitResult | ListRootsResult;

export interface InputResponses {
  [key: string]: InputResponse;
}
```

Typing every value as `ElicitRequest` leaves out sampling (`CreateMessageRequest`) and list-roots requests (`ListRootsRequest`).